**Why the address looks cut short**

Ben, a backend developer at a Claude Enterprise fintech, registered his team's MCP server with Claude as a custom connector at `https://tools.example.com:8443/mcp?team=ops`. When he lists the organization's servers to match them against his deployment config, the address comes back shorter and his exact-string comparison fails.

This is how the Connectors API reports it. On connectors returned by `GET /v1/organizations/connectors` (beta, Claude Enterprise only, header `anthropic-beta: ce-connectors-2026-09-16`), the `url` field holds only the origin, in the form scheme://host[:port], and never the path or query:

```json
"url": "https://tools.example.com:8443"
```

Ben therefore reduces his config entries to origins before comparing. Two connectors on the same host and port share one `url`, so he tells them apart by their `mcpsrv_` `id`. The field is null when the stored URL has no publishable origin.